**Which name do users type to install a Claude Code plugin?**

My plugin's `plugin.json` says its name is `formatter`, but the marketplace entry calls it `team-formatter`. I told colleagues to use `formatter@my-marketplace`, since the plugin's own manifest must be what counts.

**Answer:** The entry's name is the one they type. Before the `@`, users enter the `name` from the plugin entry in `marketplace.json`, even when the plugin's `plugin.json` sets a different `name`. Your colleagues need `team-formatter@my-marketplace`.

That entry `name` has character rules too. It may hold only letters, digits, `.`, `_`, and `-`, and its first character must be a letter or digit. `claude plugin validate` fails any other name, and Claude Code can't install a plugin named that way.